**When an MCP server asks you to visit a link**

A server may interrupt a call with a message and an address to visit. In the terminal Inspector, press `o` to launch that address in your browser, which works only for http and https links. Once you have finished there, `Enter` tells the server that the step is done. If you don't want to go ahead, `d` declines the request, while `Esc` cancels it. This screen is the URL elicitation dialog of the MCP Inspector TUI, one of two elicitation modes that the TUI supports alongside `form`.